**Reading every page of external key configs**

When an organization has more external key configs than fit on one page, the Claude API hands them out through a cursor. Make the first call to `GET /v1/organizations/external_keys` (List External Keys) without one, take the opaque value returned in the response, and send it with the next call. Stop once that value comes back null. The response field holding the cursor is `next_page`, and the query parameter that receives it is `page`.

```
GET /v1/organizations/external_keys
GET /v1/organizations/external_keys?page=<next_page from the previous response>
```